# Questions and answers: terms, identifiers and Console settings for Claude in Microsoft Foundry

**If I reach Claude through Microsoft Foundry, whose terms apply?**
Both companies' terms do. Anthropic's data use terms govern the calls, and your use of Foundry is also subject to Microsoft's terms.

**Where are Anthropic's data use terms written down?**
They are in two documents: the Commercial Terms of Service (https://www.anthropic.com/legal/commercial-terms) and the Data Processing Addendum (https://www.anthropic.com/legal/data-processing-addendum).

**My company negotiated its own agreement with Anthropic. Which text do I read?**
Check whether that agreement covers Foundry. If it does, refer to it in place of those two standard documents.

**Does the hosting option change the answer?**
No. Claude in Microsoft Foundry has two hosting options, Hosted on Azure and Hosted on Anthropic, and Anthropic's data use terms apply to calls under either one.

**Does Anthropic learn which Azure account a call came from?**
Yes. With every Foundry call, Microsoft passes identifiers for your Azure account to Anthropic. Among them are the tenant, the subscription, and the Foundry resource that the call went to.

**We also have a Claude Console organization. Do its data retention settings extend to Foundry?**
They don't. Calls to Claude through Microsoft Foundry are outside the reach of a Console organization's retention settings, and that holds for any kind of zero data retention (ZDR) on the organization. It makes no difference that one customer owns both the Console organization and the Azure subscription.